**Memo to a new teammate: reading one of our Idira SWA federation rules**

You will be approving changes to the Workload Identity Federation rules that let our Idira Secure Workload Access (SWA) workloads call the Claude API. Each workload presents a JWT-SVID, a short-lived token carrying its SPIFFE ID, and the rule decides whether Anthropic exchanges it for an access token. Here is a rule in good shape:

```json
{
  "name": "swa-prod-my-service-account",
  "issuer_id": "fdis_...",
  "match": {
    "subject_prefix": "spiffe://prod.example.com/k8s-nodegroup/ns/my-namespace/sa/my-service-account",
    "audience": "https://api.anthropic.com"
  },
  "target": {
    "type": "service_account",
    "service_account_id": "svac_..."
  },
  "workspace_id": "wrkspc_...",
  "oauth_scope": "workspace:developer",
  "token_lifetime_seconds": 600
}
```

Start with `subject_prefix`. It should spell out the whole SPIFFE ID. When you see a `*`, ask which part of the ID changes; if no part does, ask for the full ID.

Next comes `audience`. Deleting that line does not disable the check, because a rule with no `audience` still looks for `https://api.anthropic.com`. Look at the requesting side as well. The workload should ask SWA for that audience alone, since a second service named in the same JWT-SVID could present the token to Anthropic.

Then look at `target`. We keep one rule for each Anthropic service account. A workload that needs different access gets a new rule together with a new service account, and this rule stays as it is.

Last is `token_lifetime_seconds`, which limits the life of the Anthropic access tokens issued through the rule. The rule above sets it to 600 seconds.